The teammate who keeps coming back with the most questions about Claude Code is usually prepared to start helping others with it. An engineer who has been promoting the tool can send that teammate the Claude Code champion kit and split the duties of the team's Claude Code channel with them. This handover takes negligible effort and appears in the kit under the name "Identify the next champion."